When the last few turns of a Claude Code conversation took an unwanted direction, there is a free way to drop them. Summarizing with `/compact` would rewrite the entire history, which always carries some cost. Trimming only the end leaves the earlier part identical, so it continues to match the prompt cache and no charge results. That is why Lydia Hallie, in "Maximizing the value of your Claude Code sessions," advises going back to the point just before those turns with `/rewind`.